Keeping groups and membership current by script, without clicking through Organization settings in claude.ai, is possible for a Claude Enterprise organization. Groups are how members get connected to custom roles, and they sit in the parent organization that links a company's Claude organizations together. The interface a program calls for this work is the Admin API, and the topic to look up in Anthropic's documentation is User management, which covers both members and groups.